A job-hunting agent is scanning listings when the candidate adds, "remote roles only." The developer's shortcut was to append that sentence to the output of the listing search, inside the `tool_result` block.

That is the placement Claude Sonnet 5.5 misreads most often. The model is trained to resist prompt injection, meaning malicious instructions that arrive through tool results, so user text found there can look like an attack. User text should never go inside a `tool_result` block.

Mid-turn input should reach Claude Sonnet 5.5 as a user turn. Take the user message that carries the tool results and append the candidate's words as a separate text block after the last `tool_result`. The order within that user message is:

1. each `tool_result` block, holding only tool output
2. a text block holding "remote roles only"